**What to include when asking support about a Claude Tag API failure**

If a request to the Claude Tag API (beta, for Claude Enterprise organizations only) keeps failing and you decide to contact support, keep the response body from the failed call. It contains an identifier for that request, and your message to support should include it. Copy the value from the field named `request_id`.